**Textbook passage: dividing the work between your code and the tool runner**

A tool-using application built on Claude has two kinds of code. One kind is specific to the application: what each tool is called, what input it takes and what it does. The other kind is plumbing: noticing a tool call, running the tool, returning the result and keeping the conversation in order. This repeating cycle is called the agentic loop.

The tool runner, a beta feature of Anthropic's client SDKs, supplies the plumbing. It handles the agentic loop together with error wrapping and type safety. Four duties happen automatically: tools execute when Claude calls them, requests and responses cycle as needed, conversation state is maintained, and type safety and validation are provided.

The developer keeps the application-specific half. The C# SDK makes that half easy to see, because each tool is a `BetaRunnableTool` with two notable parts. Its `Definition` carries a JSON schema describing the tool's input, and its `Run` delegate contains the code that executes when Claude calls the tool.

What that code hands back depends on the tool signature of the SDK in use. The result can be a string, or it can be content blocks. Text, image and document blocks are the available kinds, which lets a tool deliver multimodal output.

Some applications need to keep the plumbing as well. A system that pauses for a person's approval, records activity with custom logging, or runs a tool only under certain conditions should use the manual loop, in which the developer's own code processes tool calls, tool results and conversation state.